Tomás, a freelance developer, wrote a `while True` loop with a sleep timer to check an MCP server for new mail, and he keeps second-guessing the interval. In the MCP Events extension (SEP-3415, created 2026-10-05), the non-normative client SDK guidance moves that loop into the SDK.

In poll mode, the SDK runs one background loop per subscription that calls `events/poll` at the interval the server recommends. That interval is clamped to a configurable floor, which defaults to 1000 ms, so with the default the SDK waits at least a second between polls even when a server suggests less. Events are yielded to the subscription's async iterator. Tomás neither implements nor manages the polling loop; in the illustrative Python SDK he only iterates:

```python
sub = await client.subscribe("email.received", arguments={...}, delivery="poll")

async for event in sub:
    details = await client.call_tool("get_email", {"id": event.data["messageId"]})
```